**Worked example: laying out a company newsletter**

Suppose a user asks Claude for a company-wide update, and Claude follows the company newsletter guide in the internal-comms skill of Anthropic's anthropics/skills repository. The guide's example template has four sections, each headed by an emoji code. A shortened version looks like this:

```
:megaphone: Company Announcements
- Announcement 1

:dart: Progress on Priorities
- Area 1
    - Sub-area 1

:pillar: Leadership Updates
- Post 1

:thread: Social Updates
- Update 1
```

Only "Progress on Priorities" nests its bullets, with sub-areas placed under each area.

The reason for dividing the update is scale. The guide pictures a company of 1000+ people running many teams and initiatives, so it recommends grouping similar items and highlighting the company's different areas well. The template is one possible layout, and the guide also suggests clusters such as {product development, go to market, finance}, {recruiting, execution, vision} or {external news, internal news}.

To fill the layout, imagine that the calendar shows an All-Hands meeting with a document attached. The guide tells Claude to look for meetings with large attendee lists, particularly All-Hands meetings and big company announcements, and it considers their attached documents great links. A bullet on that meeting, carrying the link, could sit under Company Announcements.

Other items are weighed against the guide's priorities: company-wide impact rather than team-specific details, leadership announcements, major milestones and achievements, information affecting most employees, and external recognition or press. The finished update should come to roughly 20-25 bullet points and be easy to consume in Slack and email, where it will be sent.